**File edits and shell commands in one request**

*Total beginner here. I'd like Claude to fix a file and then run my tests. Do I have to choose between the editing tool and the shell one?*

You can use both. The text editor tool (`str_replace_based_edit_tool`) works alongside other Claude tools, such as the bash tool, which runs shell commands. Two checks apply when you combine tools in a Messages API request. First, each tool has a version, like `text_editor_20250728`, and that version should match the model you are calling. Second, account for the additional tokens of every tool in the request, not only the editor. The editor's share with `text_editor_20250728` is 974 input tokens on Claude 4.7 and later models and Claude Mythos Preview, or 745 on Claude 4.6 and earlier models.